A risk-focused review of system design, covering auth routes and failure modes and producing quantified architecture diagrams, is one of four core analyses that the Opsera DevSecOps plugin offers, according to its entry in the Claude plugin marketplace. A developer who wants this review of a project runs the plugin's architecture command:

```
/architecture-analyze
```